**Q: On our Claude apps gateway every developer has a spend limit, but I want one shared pot for the whole platform team. Is that possible, and does it replace the individual limits?**

It is possible, and it does not replace them. Claude Code 2.1.316 (October 31, 2026) added pooled group budgets to the Claude apps gateway. A pooled group budget is one monthly budget that a group's members share. It sits on top of each member's own limit, so the individual limits you already have stay in force alongside the shared one. You set it with `pooled_budget` on the spend limits admin API. For your case, that means a pooled budget on the platform team's group.